After switching a streamed Claude Messages API request over to status lines, a developer may notice that the thinking summaries are gone. This is expected, since the status lines occupy the summary's place in every thinking block and a request can have only one of the two. An app that needs to show the reasoning should keep summaries. The status lines are thinking titles, a beta feature selected with `display: "titles"` and the `thinking-display-titles-2026-12-01` beta.